**Q: Where's the IAM role ARN for an agent's runs in the Terraform data?**

Look under `execution_identity`, the read-only attribute of the `anthropic_beta_agent` data source (Anthropic Terraform provider) that gives the execution principal for runs of a Claude Managed Agents agent. It contains two nested attributes. The first, `aws_role`, has a String field named `role_arn` that holds the IAM role's ARN. The second, `service_account`, has no fields of its own, so there is nothing to read inside it. The path you want is `execution_identity.aws_role.role_arn`, though an agent whose runs carry no customer-named principal has the identity `{"type": "service_account"}`.

```hcl
output "role_arn" {
  value = data.anthropic_beta_agent.example.execution_identity.aws_role.role_arn
}
```